A traveler who wants to see a booking's baggage allowance or check live flight status without leaving Claude has a listed option in the Claude marketplace. The same option covers searching and comparing flights, retrieving booking details, reading city guides and finding promotions. These capabilities are the ones claimed in the listing for the official Turkish Airlines MCP App, which says that all of them are available directly inside Claude.